**Q: My impression was that through 2025 AI mostly helped with small pieces of code, and that handling a whole workflow was something Anthropic only forecast for 2026. Is that how Anthropic told it?**

No. Anthropic placed that discovery in 2025. Its January 21, 2026 article, "Eight trends defining how software gets built in 2026," said that in 2025 engineering teams discovered AI could handle entire implementation workflows. The examples it gave were writing tests, debugging failures and navigating complex codebases. Anthropic's forecast for 2026 was a step beyond that: it predicted these capabilities would expand significantly during the year. The same article summarized the situation with the line "Coding agents are now collaborators."